**Link account**, on the **Linked accounts** page of Claude Platform's Verification Portal, is also where you grant access again after a refresh says “Couldn’t verify access”. Click it and enter the same cloud account. A Google Cloud project must be entered by its project ID, not by the number shown on the page. Next, run the setup that the portal displays, click **I’ve granted access**, and finish with **Verify**.